Priya develops partnerships for a packaging supplier, and her next prospect is a family-owned manufacturer that publishes little about itself. She wonders whether a research brief on such a company is worth requesting at all.

The Sales / Business Development tear sheet in the partner-built S&P Global plugin (GitHub repository anthropics/financial-services) anticipates this case. Its reference file says three queries are usually sufficient and return rich results for well-known companies. For smaller or private companies, Query 2 (strategy and earnings) and Query 3 (relationships and news) may come back sparse.

The reference treats thin results there as fine. Its reasoning is that the qualitative sections still deliver value because Claude synthesizes whatever is available into useful framing. By that account, Priya's brief may have less on strategy and relationships than one on a well-known company would, but it is still meant to help her prepare.